**Why a request count is null in a Claude API cost report**

A request count cannot be attributed to individual cost components, so splitting a report by `cost_type` or `token_type` leaves that count null on the resulting rows. Anyone who needs the number should take it from the ungrouped response. A second subtlety affects sandbox and code-execution events: their rows, which show `product: null`, tally execution spans where other rows tally API requests. The field in question is `requests`, inside the `cost` object of Get Cost By Dimension (`GET /v1/organizations/analytics/cost`, in beta).